**Q: Our billing person needs access to the new workspace. Do I write a member resource for her like I did for the developers?**

You don't need one, and it wouldn't work. Billing members and organization admins already hold a role in every workspace, so the API rejects adding them to a workspace, and it rejects removing them from one as well. In the Anthropic Terraform provider, `anthropic_workspace_member` is meant for people whose organization role is something like user or developer. Keep the resources you wrote for your developers, and leave admins and billing members out of your membership definitions.